**Claude through Google Cloud: the Google managed service**

A company can buy Claude through Google Cloud. In that arrangement, Claude Code and Claude Desktop send their requests through the company's own Google Cloud project. People sign in with Google Cloud credentials, which makes an Anthropic API key unnecessary, and the bill for the usage comes from Google Cloud.

Google Cloud offers Claude as two services. They have different setup procedures, and what separates them is the operator. With Claude Models on Google Cloud (Google managed), Google runs the Claude models inside Agent Platform, the part of Google Cloud formerly called Vertex AI. With the Anthropic managed service, Anthropic operates the Claude API. Because the steps differ, the first job is to find out which of the two the company has.

For the Google managed service, setup comes in three parts:

1. **Project preparation.** Someone readies the Google Cloud project. This happens once.
2. **Personal access.** Each person gives their own account access.
3. **App connection.** Each person points the app they use, Claude Code or Claude Desktop, at the project.

The third part looks alike in both apps, since Claude Code and Claude Desktop ask for the same pair of values: the Google Cloud project ID and a region, for example `global`.

A Claude Code user can tell that setup is finished by two signs. Claude Code replies to a message, and the `/status` command displays the project ID.